Before pasting a maintenance command for a Claude Enterprise MCP tunnel, confirm that its assumptions fit your install. On Docker Compose, you should be in the install's deployment directory. On Helm, the command expects `values.yaml`. These conventions hold unless the step states something different. If your install was given a custom name, edit each step and command so that your name takes the place of the default, `mcp-tunnel`.